**Projects used from Chat need their folders selected again**

Every project that a person uses from Chat needs its folders reselected on a new device, followed by a new conversation in that project. This applies after an administrator has copied the person's Claude Desktop on third-party (3P) data from the old device. The folders to pick are the same ones as before. To reach them, the user clicks **Add** beside **Folder** and goes to **Choose a different folder**; when the menu offers **Choose a folder** in its place, that item is selected first.